A recipe-nutrition labeling tool holds thousands of bulk outputs and uploaded files for a bakery group that is leaving. Some are worth keeping and some have to go, and nobody has sorted them. A teammate suggests closing the workspace now and dealing with the pile afterward.

On Claude Platform, archiving a workspace linked to a user profile leaves its files and message batch results undeleted, and from then on they can be neither downloaded nor deleted. The archive is also irreversible. Both halves of the sorting must therefore happen beforehand. When deleting this Enterprise Frontier Safeguards (EFS) customer's user profile, the team first stops requests carrying the profile ID and waits for open Safety Cases to close. It then downloads the files and results it needs, deletes those it must erase, and only then archives each linked workspace.